**Q: I want Claude to call my inventory tool once per item in a list and skip anything discontinued. I assumed that logic has to live in my own orchestration code. True?**

Not with programmatic tool calling (PTC) on the Claude API. Under PTC, Claude itself writes a script in which your tools are invoked as functions. It handles the returned values with everyday control flow: a loop to walk the item list, a filter to drop discontinued entries, and a branch to treat special cases differently. The script does not execute in your application. It runs in the code execution container, the Anthropic-hosted sandbox behind the code execution tool.